Why does a courier firm's route planning tool keep telling Claude to look somewhere else? The developer sees status 307 on every call and starts sketching a small shim that follows the hop.

No shim is needed. The tool is a Model Context Protocol (MCP) server behind an MCP tunnel in Claude Enterprise, and the tunnel's proxy passes the server's answer back unchanged, redirects included. When the proxy logs `request completed` with 301, 302, 307, or 308, the fix is in the connector URL, the address that claude.ai uses for the server.

She finds the path that the server redirects to and puts that final path in the connector URL. A trailing slash counts: if the final path is `/mcp/`, the URL ends in `/mcp/` and not `/mcp`. For a research preview tunnel, this guidance holds only on release 3.0.0 or later.